**Log line `relay reports this tunnel at capacity`**

`relay reports this tunnel at capacity` confirms that a Claude Enterprise MCP tunnel refused a tunnel client because the tunnel was at its limit. The refused client waits and keeps logging `relay authenticated`, but the capacity line shows up only in about the first minute of that wait. Read the tunnel client's log without `--since` so that the early part is included. On Helm, an older occurrence from a pod with `2/2` under `READY` needs no action.